# How to Fetch and Track a Zoom Meeting over REST

These steps follow the meeting dashboard example in the Zoom plugin (partner-built/zoom-plugin in anthropics/knowledge-work-plugins), an Express server that calls Zoom with axios.

**1. Obtain an access token.** Join `ZOOM_CLIENT_ID` and `ZOOM_CLIENT_SECRET` with a colon, encode the result in base64, and send it in an `Authorization: Basic` header. The POST has a null body, and the token is the response's `access_token`.

```javascript
async function getAccessToken() {
  const credentials = Buffer.from(
    `${process.env.ZOOM_CLIENT_ID}:${process.env.ZOOM_CLIENT_SECRET}`
  ).toString('base64');
  
  const response = await axios.post(
    `https://zoom.us/oauth/token?grant_type=account_credentials&account_id=${process.env.ZOOM_ACCOUNT_ID}`,
    null,
    { headers: { 'Authorization': `Basic ${credentials}` } }
  );
  
  return response.data.access_token;
}
```

**2. Request the meeting.** Call `GET https://api.zoom.us/v2/meetings/{meetingId}` with the header `Authorization: Bearer <token>`. The example's `getMeetingDetails` function does this and returns the response data.

**3. Store a record for later events.** The route `GET /api/meetings/:meetingId` saves the fetched details together with empty `participants` and `events` arrays and `tracking_status: 'active'`, so that webhook events arriving afterward can update the record.

```javascript
const details = await getMeetingDetails(meetingId);

meetings.set(meetingId, {
  ...details,
  participants: [],
  events: [],
  tracking_status: 'active'
});
```

Here `meetings` is an in-memory JavaScript Map. The example's own comment says to use Redis or a database in production.

**4. Reply to the caller.** A successful response carries five meeting fields, `id`, `topic`, `start_time`, `join_url` and `host_email`, along with the message "Meeting tracked. Events will be received via webhook."

**5. Handle failure.** If the call fails, the route responds with the upstream error's HTTP status, falling back to 500 when there is none, and includes the error message in the JSON body.